To save typing, a museum's systems administrator, Hana, permitted Claude's Google storage traffic with a single starred entry. Addresses under that name work, but the plain storage address doesn't.

In the **Allowed Google hosts** field of a Claude Tag Google Cloud connection, a wildcard as the leftmost label matches any subdomain but not the name itself. Her entry `*.storage.googleapis.com` therefore leaves out `storage.googleapis.com`. To cover both, the list needs two entries:

```text
*.storage.googleapis.com
storage.googleapis.com
```

Hana doesn't have to reconnect anything. The list can be changed later in the connection's **Edit connection** dialog, which she opens from the connection's row on the **Claude's connectors** tab. Any host she adds must be `googleapis.com`, a subdomain of it, or a subdomain of `clients6.google.com`.